**The callback code and what it is exchanged for**

The code is what `auth.claude.com` attaches when it redirects the browser back after a customer approves a link in Linked billing (Claude Platform OAuth, beta). The browser delivers it to your back end. There, check the callback's `state` and `iss` values first. Then send the code to `auth.claude.com` in the code exchange, which returns the connection ID and OAuth tokens for your back end to store.